**Q: The refactor that stops our code from editing history is two sprints away. What would it take to run on Claude Mythos 5.2 in the meantime, and what's the catch?**

A: Two additions to the request: the `thinking-binding-controls-2026-08-01` beta header, and `thinking.block_binding.prefix_mismatch_behavior` set to `"drop_block"`. Ordinarily, Claude Mythos 5.2 and Claude Fable 5.2 return a 400 error when a request fails the prefix check, meaning the `system` prompt, `tools`, or an earlier message changed ahead of a thinking block. With the setting in place, the API drops the affected thinking blocks and continues, and the response names them in the top-level `input_transformations` array. The catch is that dropping blocks can raise output tokens. Use it as a stopgap, and keep the refactor on the schedule.